**`claude_science_package_mirror_conda_channel_changed`**

The update type `claude_science_package_mirror_conda_channel_changed` belongs to a `ClaudeOrganizationSettingsUpdated` activity in the Compliance API (`GET /v1/compliance/activities`). It records a change to the Claude Science package mirror setting for the conda channel. `current_value` and `previous_value` are strings holding the HTTPS URL of the organization's conda channel mirror, and null means no mirror is set. This example uses a placeholder address:

```json
{
  "type": "claude_science_package_mirror_conda_channel_changed",
  "current_value": "https://mirror.example.com/conda",
  "previous_value": null
}
```